**Bring your own client, with a public client**

**Bring your own client** is the **OAuth** menu setting for a Claude Desktop managed MCP server whose identity provider requires an OAuth client registered by the administrator and has no dynamic client registration. In the basic case, the administrator registers a public OAuth client of the native or desktop application type, with no secret and with the redirect URI `http://127.0.0.1:53280/callback`. The only field to fill in is **Client ID**. A provider that also insists on a client secret needs more fields.